Omitting `version` from a Claude Managed Agents agent update (`POST /v1/agents/{id}`) makes the update unconditional, with no check against the agent's current version number. If two updates run concurrently, the most recent one silently replaces the other, and neither caller receives an error. This mode fits hand-rolled sync loops where the loop owns the agent, for instance a CI script that pushes checked-in agent definitions with `agents.update()`.